Hana highlights a failing line in a generated bundle and asks Claude Code's chat panel in VS Code about it. The text isn't attached, although selections from her source files always are. The bundle's folder is in her `.gitignore`.

By default, the Claude Code VS Code extension adds selected text to chat panel messages. For two kinds of files, it adds at most the path:

- Workspace files matching `files.exclude` or `search.exclude`
- Files git ignores, while VS Code's `search.useIgnoreFiles` and the extension's `respectGitIgnore` are both on, which is the default

Hana's bundle is the second kind. Turning off either setting lifts the git condition, unless the file also matches an exclude setting.

The filter covers the chat panel only. When the Claude Code CLI runs in VS Code's integrated terminal, Claude can receive text selected in these files.